**Telling the Claude API which key to turn off**

The key to be disabled is identified in the URL itself, by its ID, a string such as `apikey_01BcDeFgHjKmNpQrStUvWxYz`. That ID goes between `api_keys/` and `/disable` in the request path, and the parameter that carries it is named `api_key_id`, the only path parameter of the Claude API's Disable API Key endpoint. A caller may also send the header `anthropic-version`, but it isn't required.

```
POST /v1/organizations/api_keys/apikey_01BcDeFgHjKmNpQrStUvWxYz/disable
```